A developer debugging a Zoom integration may hit an authentication error, a webhook problem or a message that fails to render. These three kinds of failure are the groups used by the error-codes reference in the team-chat skill, which lists common patterns for each. The skill belongs to the Zoom plugin, a Claude plugin built by a partner and kept in the GitHub repository anthropics/knowledge-work-plugins for planning, building and debugging Zoom integrations.